**Do I have to watch the event stream to know when an agent needs a person?**

Our Claude Managed Agents sessions run while the team works on other things. I'd like our backend to be told when one is waiting for someone to approve a tool call.

**Answer:** Webhooks cover this. In Claude Managed Agents (beta), you can subscribe to webhooks and receive a notification when a session pauses for input. Receiving events from the session event stream is the other way to learn about it.

The notification tells you about the pause, and you still have to answer the call. For each tool call whose `evaluated_permission` is `"ask"`, send a `user.tool_confirmation` event with the tool-use event's ID and a `result` of `"allow"` or `"deny"`.